**Q: Our marketing lead keeps asking whether AI assistants mention us. Someone told me the Botify plugin for Claude only tracks ChatGPT. Is that true?**

A: No, ChatGPT is one of four products named. According to the Claude marketplace listing for Botify MCP, the plugin that brings Botify's GEO and SEO data into Claude, you can use Botify's AI Visibility to see how ChatGPT, Gemini, Perplexity and Google AI Mode cite your brand. AI Visibility is the name that the listing gives to this brand-citation view. The exact wording is: "Use AI Visibility to see how ChatGPT, Gemini, Perplexity, and Google AI Mode cite your brand."